**Timeline: From Infrastructure to Multiple Production Agents**

Anthropic's financial services guide to building autonomous AI agents offers two planning structures in Chapter 6 for Claude-powered agents on AWS. One is a three-phase roadmap: prove value with a pilot, expand strategically, scale across the enterprise. The other is a four-phase implementation timeline template, laid out below. The guide frames the whole effort as planning that must address regulatory requirements, risk management and operational resilience.

**First: Technical Foundation.** Bedrock is set up in a production VPC with security controls per FFIEC guidelines. Claude model access is arranged and tested, and MCP servers are deployed for 1-2 data sources. The expected outcome is secure infrastructure meeting compliance requirements.

**Second: Pilot Development.** The use case is documented and approved, the agent is developed with domain experts and tested with business users, and model validation documentation is produced. This phase should yield a validated agent with documented performance metrics.

**Third: Production Readiness.** Milestones are an information security review, a model risk assessment under SR 11-7, business continuity planning and a controlled production release. The result is an approved agent in production with monitoring.

**Fourth: Scaling and Optimization.** Additional use cases are deployed, and the expected outcome is multiple agents supporting business processes.

The guide explains that financial institutions, unlike teams in industries that deploy and iterate quickly, face regulatory approvals, risk assessments and stakeholder alignment at every stage. It says realistic expectations set upfront help win executive buy-in, obtain sufficient resources and prevent a longer-than-anticipated deployment from being seen as a failure.